When Claude, working in Slack through Claude Tag, calls a connected service from a runner inside your network, the request may need a credential. That credential can come from one of three places. It can be saved in your organization's settings, it can come from an AWS or Google Cloud identity that the proxy holds, or it can be an entry in the proxy's secrets file. The component that draws on these places and adds the credential is the self-hosted Agent Proxy.